**If I ask Claude for our average bill size through Ceviche, I assume it skims some records and gives me a rough estimate?**

No, according to Ceviche's listing in the Claude marketplace, those figures are not estimates. Ceviche MCP, the read-only connection between Claude and a team's books on the Ceviche finance operations platform, can return totals, counts and averages across the whole team's books. The listing describes these numbers as "computed by Ceviche rather than estimated." So when you ask for an average, a count or a total, Ceviche's claim is that its own platform does the calculation over the team's books, and Claude gives you that computed result in its answer.